**Warnings and fixes in Claude Code's `/usage`**

`/usage` in Claude Code was improved in version 2.1.305, released October 20, 2026. Each warning it shows became a one-line fix that names where the warning comes from, and pressing `f` applies the fixes. Those same fixes also appear in two other places: VS Code and the `/doctor` command.